**A slow query and an unclear requirement turn up mid-task**

While adding a filter to a report page, Claude Fable 5.1 notices an old slow query and finds that the request can be read two ways. A developer who wants a tight change would like the query left alone and listed as a follow-up, unless the filter can't function without touching it. On the unclear point, the developer wants just the best-supported interpretation, judged by the request's wording and nearby code, with the assumption named in the summary. Anthropic's scope instruction asks for this handling.